**Q: AI Fluency for Scientists: long lectures or short bits? I only get small gaps between experiments.**

Short bits. In AI Fluency for Scientists, the beta course on Claude Academy, every lesson runs 2 to 7 minutes. Most of the 40 lessons are hands-on exercises that you do in Claude, so expect to spend much of the time trying things yourself. As an example, lesson 32, "Think more ambitiously: level up your ideas," is listed at 2 minutes and has you send Claude a prompt about one of your experiments, then respond to its ideas. The whole course adds up to about 3 hours.